**How review files get deleted by the review role**

Through the review role, Anthropic deletes a review case, summary or notice from a customer's Enterprise Frontier Safeguards (EFS) Amazon S3 bucket by listing object versions and deleting them with `s3:DeleteObjectVersion`. A plain `s3:DeleteObject` is never granted to that role, and nothing under `review-responses/*` can be deleted by it. The Terraform setup file ties both version permissions, on `review-cases/*`, `review-summaries/*` and `review-notices/*`, to this condition:

```hcl
StringEquals = { "aws:SourceIdentity" = "anthropic-efs-review-removal" }
```